"It's hooked up, I did it yesterday," a tooling supervisor tells Claude about her CAD program, Autodesk Fusion. She has also seen Fusion named in a configuration file, and she expects a status report to show it as working.

Neither point is enough in the Claude for Manufacturing plugin. Its `known-systems.md` reference says a connector, the link between Claude and an outside system, is reported live only when its tools are present in the session and return for that account. Being declared in the plugin's `.mcp.json` file does not make a connector live, and neither does a customer saying that it is set up.

Fusion is the only one of the four supported connectors declared in `.mcp.json`, yet the same test applies to it. The supervisor can check that Fusion MCP Server is enabled and that Fusion is open with a document, which the server needs.